**Q: I'm new to this. When people say "Claude for lawyers," is that one app or several different things?**

It is several. Anthropic's guide to Claude for the legal industry describes five forms in which Claude is available to lawyers: Claude Chat, Claude Cowork, Claude for Microsoft 365, Claude Platform, and Claude Managed Agents.

The guide lists all legal staff as the primary users of the first three. Chat is the conversational interface at Claude.ai, Cowork is a desktop application for multi-step matters, and Claude for Microsoft 365 works with apps such as Word and Outlook. The other two serve builders: the Claude Platform is Anthropic's API for custom applications, and Claude Managed Agents has Anthropic run a team's custom agent as a hosted service.